**Setting up Python for a planner-and-readers team**

Aisha, a graduate student, wants a strong model to plan her literature checks while cheaper ones read, and she needs to know what to install. The Claude Cookbook orchestrator-pattern notebook (July 2, 2026) gives a starting setup for Claude Managed Agents with the Anthropic Python SDK.

It installs `anthropic>=2.0.0` and uses the beta `managed-agents-2026-04-01`. The orchestrator, which plans and synthesizes, defaults to `claude-fable-5-1`. The workers, which read the web, default to `claude-sonnet-5-5`. The beta list is passed as `betas=BETAS` to `client.beta.agents.create`.

```python
# pip install -qU "anthropic>=2.0.0" python-dotenv
import anthropic

BETAS = ["managed-agents-2026-04-01"]
ORCHESTRATOR_MODEL = "claude-fable-5-1"
WORKER_MODEL = "claude-sonnet-5-5"
client = anthropic.Anthropic()

worker = client.beta.agents.create(
    name="search-worker",
    model=WORKER_MODEL,
    betas=BETAS,
)
```

Aisha still adds the worker's tools and system prompt to that call.